**Q: What is "Scaling development with remote agents"? Is it an article or a course?**

It is an on-demand webinar from Augment Code and Anthropic. The full title is "Scaling development with remote agents: Best practices and deep dive with Augment Code." The two companies present it as a technical deep dive into how remote agents, meaning AI agents that run in the cloud, are transforming software development. Its description also calls it a workshop. The featured speakers are Cal Rueb, Member of Technical Staff at Anthropic, and Lior Neumann, Member of Technical Staff at Augment Code.